How much judgment a delegated task requires decides which model a worker agent should use in a Claude Managed Agents (beta) multiagent session. A worker here is an agent on the coordinator's roster that takes over bulk reading. If its job is mainly to search sources and extract findings, the choice is Claude Haiku 5.5. If it has to exercise more judgment along the way, the choice is Claude Sonnet 5.6.